Resending the paused assistant message unchanged is the ordinary way to continue a Claude web search turn that stopped with `pause_turn`. A loop built that way needs a change once its requests enable Resumable Messages, which are in beta. With the feature on, a continuation that carries no token may be answered with a 400 error by the Messages API. The fix is to continue from the paused response's resumption token.